A hobbyist running a recipe assistant notices a bug: the list of recipe names from his server shows up as one long string with brackets and quotation marks. When he "fixes" it by decoding everything as JSON, the ordinary recipe text stops loading.

Both symptoms come from treating all content alike. Resources in MCP (Model Context Protocol), the data a server exposes for use in prompts, can return different types of content. The MCP client therefore needs to check each resource's MIME type, the label describing its format, and parse accordingly. In a Python client that label is `resource.mimeType`.

There are two main scenarios. A JSON resource, marked `application/json`, needs parsing with `json.loads(resource.text)`. A plain text resource can be returned as-is, as `resource.text`. Branching on the MIME type gives him a parsed list for the names and untouched text for the recipes.